**Commercial and consumer products in Anthropic's privacy terms**

Claude for Work and the Anthropic API are examples of Anthropic's commercial products, while Claude Free, Pro and Max are examples of its consumer products. Use of Claude Code from a Free, Pro or Max account falls on the consumer side. The distinction matters for data roles: Anthropic's explanation that a Claude for Work customer is the Controller of User data and Anthropic is the Processor concerns commercial products. Consumer products are addressed separately.